**Finding the identifier that Get Bundle Target needs**

Before calling Get Bundle Target, a beta Claude Tag endpoint of the Claude API, you need a `btgt_` identifier for the `target_id` path parameter. The Slack channel's or workspace's identifier does not serve this purpose. Two other endpoints supply the correct value in their responses: one is Attach Bundle, and the other is List Bundle Targets.